**How to steer Claude's tool use with an MCP server's `instructions`**

This procedure follows the server-capabilities reference of the `build-mcp-server` skill, part of the `mcp-server-dev` plugin in anthropics/claude-plugins-official.

**Step 1: Pick the hint.** Look for tool-use guidance that has no natural home in one tool's description. An ordering rule that spans two tools is an example: search first, because item IDs cannot be guessed. The `instructions` string is placed directly in Claude's system prompt, and the reference advises putting the fix there when Claude keeps misusing a server's tools. It ranks this line of config as the highest-leverage one-liner in the spec.

**Step 2: Set it on the server.** In TypeScript, `instructions` goes in the second argument of the `McpServer` constructor:

```typescript
const server = new McpServer(
  { name: "my-server", version: "1.0.0" },
  { instructions: "Always call search_items before get_item — IDs aren't guessable." },
);
```

In Python it is a keyword argument to `FastMCP`:

```python
mcp = FastMCP("my-server", instructions="Always call search_items before get_item — IDs aren't guessable.")
```

**Step 3: Skip the capability check.** The server declares `instructions` implicitly, the client needs to support nothing, and the feature always works, so there is no fallback to write.

**Step 4: Do not assume the same of other features.** Sampling, elicitation and roots each require client support, expressed as `sampling: {}`, `elicitation: {}` and `roots: {}`. Before using any of the three, inspect what the client offers with `server.getClientCapabilities()` in TypeScript or `ctx.session.client_params.capabilities` in fastmcp. When elicitation is unsupported, for instance, the fallback is to return text and ask Claude to relay it.